Early access to something not yet in the standard Claude API, whether an experimental feature or a new model capability, is granted through beta headers. A developer who wants the Messages API to replace older conversation content with a summary at a chosen token threshold is asking for one such beta, threshold compaction. Its required beta header is named `compact-2026-01-12`.